The Security posture page in claude.ai changes when an organization cannot save attestation comments, the written answers stored with attestations on security controls. It displays no comment box and asks for no answer when someone attests. Some data-handling settings, such as those of a HIPAA-ready Enterprise plan, can have this effect. Such a setting applies even if the organization also uses customer-managed encryption keys (CMEK) or zero data retention (ZDR) for Claude Code.